**Troubleshooting: an LLM judge keeps favouring one side of a pairwise comparison**

*Symptom.* An eval uses an LLM judge, a model that scores other models' answers, to pick the better of two responses. One variant wins more often than a human reading the pairs would expect. Four known judge biases can explain this, and each has its own fix.

*The winner usually sits in the same slot.* This is position bias. Assign the responses to A and B at random for each case. Alternatively, score each pair in both orders and average the two results.

*The winner is usually the longer response.* This is verbosity bias. Left uninstructed, judges reliably lean toward longer answers, so the judge prompt has to state that length earns no credit for its own sake.

*The winner comes from the judge's own model family.* This is self-preference: a judge tends to like outputs that resemble what it would have written. Do not let the exact model under test grade itself. Where the call is close, consider a judge from another family or a small jury of judges.

*The winner carries a flattering name in the judge prompt.* This is label deference. If one response is introduced as the "reference", the "baseline" or the "human" one, remove that description so the judge cannot tell which is which.

*Confirming that the judge is now usable.* Have a person label a few dozen cases independently, run the judge on them and report how often the two agree. When agreement on clear-cut cases is well under about 90%, the judge prompt needs another revision before its scores are allowed to steer changes to the prompt or configuration being evaluated.